**Inline MCP servers in explicitly passed agents**

An agent definition handed to Claude Code with `--agents`, or through the SDK `agents` option, can carry its own MCP servers inline under `mcpServers`. Before version 2.1.153, those inline servers were stripped out under strict MCP configuration. From May 28, 2026 they were kept, and any subagent MCP server that was blocked produced a visible warning. The flag whose behavior changed was `--strict-mcp-config`.